A finance lead preparing the numbers for an acquisition asks the legal team whether the deal will set off executive payouts or bring lawsuits along with it. The diligence-issue-extraction skill in Anthropic's corporate-legal plugin covers both areas with standard checks. In employment documents, it looks for severance triggered by a change of control (the parachute cost), the risk of losing key employees, pending employment litigation, and classification risk, meaning contractors who look like employees. In litigation documents, it looks at pending matters and their reserves, threatened claims, regulatory inquiries, and pattern litigation such as consumer class actions. The finance lead's payout question maps to the severance check, and her lawsuit question maps to the litigation checks on pending matters, reserves and threatened claims.